**Q: A teammate told me the Helm chart for Claude Platform's MCP tunnels only works if you paste in credentials yourself. Is that right?**

No, hand-supplied credentials are only one of two options, and they are not the recommended one. The Anthropic Helm chart for MCP tunnels (research preview on Claude Platform) can authenticate to the Tunnels API in these ways:

- **Programmatic access (recommended).** The chart's setup component authenticates through Workload Identity Federation. This path requires a federation rule scoped to `workspace:manage_tunnels`.
- **Manual provisioning.** You skip programmatic access altogether, obtain the tunnel token from the Claude Console, generate the CA and server certificate yourself, and hand the credentials to the cluster as Secrets.

Your teammate described the second path. If you can create a federation rule for your cluster, choose the first.